**The Messages API on Google managed and Foundry platforms**

The Messages API is the only API listed for adaptive thinking on three platform options: Claude Models on Google Cloud (Google managed), Microsoft Foundry (hosted on Anthropic) and Microsoft Foundry (hosted on Azure). Adaptive thinking means that Claude determines, request by request, whether to think and for how long. Its availability listing has no Managed Agents entry for any of the three.